Priya runs a two-person startup and wants Claude to answer questions using data that lives in other services. Her prototype works, but most of her week went into glue code: describing each action to Claude, calling the outside service, and wiring the results back in. She wants Claude to have the information and abilities it needs without spending every sprint on plumbing.

Model Context Protocol (MCP) fits this need. MCP is a communication layer that provides Claude with context and tools without requiring the developer to write a lot of tedious integration code. Priya's application connects to an MCP server, a specialized interface to an outside service, and the tools that server exposes become available for Claude. The definitions and the execution of those tools are handled in the MCP server, so her own code no longer has to contain them.